**`CLAUDE_CODE_USE_VERTEX` in commerce-agents**

`CLAUDE_CODE_USE_VERTEX=1` selects GCP Vertex AI for the Agent SDK runtimes in Anthropic's commerce-agents repository. It is required together with `ANTHROPIC_VERTEX_PROJECT_ID` and `CLOUD_ML_REGION`. Authentication uses Application Default Credentials. Model ids are first-party ids with `@` placed before a date, as in `claude-haiku-4-5@20251001`. `ANTHROPIC_VERTEX_BASE_URL` is optional.

```python
from shopping_agent_sdk import make_options

options, toolset = make_options()
options.env.update({
    "CLAUDE_CODE_USE_VERTEX": "1",
    "ANTHROPIC_VERTEX_PROJECT_ID": "your-project",
    "CLOUD_ML_REGION": "your-region",
})
```